**Q: I set Connectors in new chats to "At the start of every chat", so Claude should never have to look up a connector tool again. Right?**

That isn't guaranteed. With **At the start of every chat**, Claude can use a connector tool without searching for it first in some chats. In other chats, Claude still searches for a connector's tools, even with this option selected. There is also a space cost: tools that are loaded leave less room in the chat for your messages and files. The option is in the **Connectors in new chats** menu under **Settings > Capabilities** on claude.ai or in the Claude desktop app, and the alternative is **Only when a chat needs them**.